**Q: We already have a style guide and templates. I assume the litigation-legal interview will still make me answer every house-style question from scratch?**

No. In "Pillar 3 — House style" of the in-house path, the `/cold-start-interview` skill in Anthropic's claude-for-legal litigation-legal plugin tells Claude to ask for documents first: a house-style guide, a template board memo, a hold-notice template or exemplar demand letters. You can paste the contents, share file paths, or say "no". Claude is instructed to walk the structured questions only if you have none to share. For teams in that position, the skill also has Claude make an offer: "If you didn't upload a house-style guide or templates, want me to write your house-style rules up as a standalone style memo?"